At the top of a fitness-coaching app's list of Claude API savings ideas sits "move to a cheaper model", with the largest estimate. Reusing the repeated system prompt at a lower price comes third. The developer is about to start at the top and work down.

That list is ranked by savings ceiling, the most each lever could save, and it should be labeled that way, because ranking does not set application order. Free wins come first: prompt caching, input-token hygiene, loop hygiene, output-token hygiene and batch processing lower cost without lowering output quality. Caching leads and stays on permanently. Tradeoffs (budgets, effort, model choice, multi-model architectures) come last, since each changes what the model can do and overshooting costs quality. The developer applies caching first, and the model switch waits until its measured quality cost has been presented and explicitly accepted.